The message `no encryption key is configured`, seen in the Compose log during a rollback of self-hosted Claude Managed Agents, means the old release is missing the encryption key you added while upgrading. Fix it in four steps:

1. Copy the `CMA_STORE__CREDENTIALS_ENCRYPTION_KEY` line from the new `.env` to the old `.env`.
2. Run `docker compose down` in the old Compose directory.
3. From the new Compose directory, start `cma-server` and run its `reseal` command, which encrypts any secrets that are still unencrypted.
4. Redeploy the old release.